If you keep starting the same workflow by hand in Claude Code, two features together can take over the repetition. First write the workflow down as a skill, which is a `SKILL.md` file under `.claude/skills/<name>/`. Then have it run at a set interval with `/loop`, the bundled skill for local recurring tasks, limited to 3 days at a time. Anthropic's Claude Code team calls this skill-and-loop combination powerful and recommends trying it on the workflows you use most.